An editor at a game studio leaves a confirmation prompt open over lunch. The prompt concerns one call from the localization agent. When he returns, the session log shows dozens of new entries: translated strings, a second script, and more calls from the first script.

Nothing is broken. The studio uses Claude Managed Agents with async tools, a beta under the `managed-agents-2026-04-01` header, in which the agent calls tools from scripts. An approval there holds exactly one call. The agent, its other scripts and the same script's other calls can all continue, and only code that needs the held call's result has to wait. The server can delay a call, so continued progress isn't guaranteed for every call either.

The developer therefore treats an open prompt as a hold on that single call, not as a pause of the session, and puts a separate approval on each risky action.